**Briefing for Clinical Supervisors: What the `memo` Skill Leaves to Students**

*Subject.* The `memo` skill belongs to legal-clinic (Claude for Law School Clinics), a plugin in Anthropic's GitHub repository anthropics/claude-for-legal. It gives clinic students a case analysis memo scaffolded in IRAC form (Issue, Rule, Application, Conclusion) with research gaps flagged. Students use it when scaffolding a memo, writing up analysis or building an IRAC memo for a case.

*Governing principle.* Because the memo is where a student's thinking is supposed to live, the skill is instructed to structure without concluding. Its output bears a prominent "the analysis is yours" label.

*Blocks reserved for the student.* The Application is a `[STUDENT ANALYSIS: ...]` block listing the facts that matter along with state-specific questions, for instance whether written notice or depositing rent in escrow is a procedural prerequisite. Applying the rule to those facts is the student's job. The Conclusion is an explicitly blank `[STUDENT CONCLUSION: ...]` block that asks for the likely outcome, how strong the defense is and where it is weak.

*The most generous setting.* Your practice-area guide sets a teaching posture through `pedagogy_posture`. Under `assist`, the skill writes the scaffold and the framework rule statement and flags items for review, and the student learns by editing. Even there, `[STUDENT ANALYSIS]` and `[STUDENT CONCLUSION]` stay blank by design.

*Disclosure.* Regardless of posture, each output includes a line beginning "Pedagogy mode: [assist/guide/teach] — set by your supervisor's guide," and it goes on to describe what the student did compared with what the skill did.